**Q: Am I right that the Moneytree plugin for Claude is meant for future planning too, and not just for looking at past spending?**

Yes, that matches how its Claude marketplace listing describes it. One of the listing's four points is "Plan ahead with confidence". Under that heading, the listing says that Moneytree lets you know whether you're on track to stay financially healthy. It also says the plugin helps you prepare for the milestones that matter, and it gives the range as running "from marriage to kids to retirement". So someone who has connected Moneytree to Claude can use it for both the current state of their finances and preparation for those life events, by the listing's account.